After a config cleanup at a community radio station, the developer of its playlist-blurb writer finds that one line has vanished from the rule admitting the service to the Claude API. It was the line naming who the identity token is meant for. Is the check now gone?

It is still active. The service uses Workload Identity Federation with Idira Secure Workload Access (SWA), exchanging a JWT-SVID (a short-lived JWT carrying its SPIFFE ID) for an Anthropic access token. A federation rule that omits `audience` keeps checking for `https://api.anthropic.com`, so omission can't disable the test. Restoring the line makes the value explicit:

```json
"match": {
  "subject_prefix": "spiffe://prod.example.com/k8s-nodegroup/ns/radio/sa/blurb-writer",
  "audience": "https://api.anthropic.com"
}
```

The token request matters too. Ask SWA for a JWT-SVID with the Anthropic audience alone, because any other service whose audience appears in that token could present it to Anthropic.